**Exercise: find the four errors in this cleanup plan**

A platform on Claude Platform still serves a customer who had Enterprise Frontier Safeguards (EFS) and keeps zero data retention (ZDR). The customer's user profile has two linked workspaces, one with a customer-held bucket attached. An engineer drafts this plan:

> The customer's traffic left EFS last week, so the bucket is already detached. We'll archive the busier workspace, which wipes its files, and delete the profile right after. Then we'll set up a new profile.

**Error 1: the bucket.** Rerouting traffic doesn't detach anything. The bucket and any key stay with the linked workspace until it's archived. Since a bucket was attached, the API rejects the delete until a 3-hour wait is over, so "right after" fails.

**Error 2: one workspace.** The API accepts the delete only when both linked workspaces are archived, each by the steps for an attached user profile. Neither archive can be reversed.

**Error 3: wiping files.** Files and message batch results survive archiving, and from then on the platform can't download or delete them. Anything to keep is downloaded, and anything that must be erased is deleted, before the archive.

**Error 4: the new profile comes last.** EFS and ZDR rely on the same eligibility mark, and deletion removes it. This customer has to be on a new, approved user profile before the old one goes. The plan should also justify the replacement, because a served customer's profile shouldn't change, and any replacement must stay within the limit on changes.